A business advisor at a local chamber of commerce wants to explain to members why Anthropic's update for owners concentrates on winning customers and on reports. She asks where those priorities came from.

They came from owners on Anthropic's spring Claude SMB Tour. More than 1,000 small business owners in 10 cities told Anthropic what they wanted Claude to take on next. About a third asked for help growing the business, which meant generating leads, answering inbound inquiries and writing proposals. Many also wanted day-to-day reporting handled for them. Anthropic says that it built the new release of Claude for Small Business around those requests, so the advisor can tell members that the growth and reporting workflows trace back to what tour attendees asked for.